A retired schoolteacher runs a small investment club that meets once a month. She prepares for meetings by talking through companies with Claude, and she wonders whether data from an investment research firm could be available inside that same conversation.

Zacks Data addresses this. It is a plugin listed in the Claude marketplace, and it offers financial data from Zacks Investment Research for use in an AI chat. The listing describes it as "Trusted Financial Data from Zacks Investment Research," which is the listing's own wording for the product. It also invites readers to use the firm's data "right in your AI chat."

To find it, she opens claude.com/marketplace/plugins/zacks-data. That page has an "Add to Claude" link, which opens in a new tab.